A secret can appear twice in a credential file, once in its proper field and again pasted into a comment. Claude Code's sandbox masking can cover those exact repeats too, provided the entry locates the secret with `extract` or `decode`; otherwise the option isn't consulted. Because the search looks for raw substrings, it suits only secrets that are long and high in entropy. The behavior is off by default, and `"maskDuplicates": true` on a `mask` entry in `sandbox.credentials.files` turns it on.